**Our rollout summary says "all personal information is under our key once CMEK is live." Anything to fix in that sentence?**

Yes, it overstates coverage. Customer-managed encryption keys (CMEK) on Claude Platform leave two kinds of people-related data under Anthropic's key:

- Account data for users in your organization, including names, email addresses, and profile pictures.
- User profile fields, such as `name` and `metadata`.

The second item comes with a warning: don't store sensitive personal data in profile `metadata`. A more accurate line for the summary would say that your key encrypts message content and files written after it takes effect, while member account data and user profile fields are encrypted with Anthropic's key.